A single cleanup pass as root across all home directories is the wrong way to clear old Claude Desktop program copies from an SSH host. After moving SSH remote sessions to preinstalled programs with `sshHostProgramsPreinstalled`, the administrator waits until all devices reaching the host have that key on and the old copies have no work running from them. The administrator then has every SSH user delete the copies in their own home directory, which are in `~/.claude/remote/srv/` and `~/.claude/remote/ccd-cli/`.